**BM25 and term rarity**

BM25 (Best Match 25), a lexical search algorithm used in retrieval-augmented generation (RAG), treats rare terms as much more important than common words such as "a" or "the". Anthropic's Claude with Google Cloud's Vertex AI course demonstrates this with the query "a INC-2023-Q4-011". The word "a" has frequency 5 and gets low importance, while "INC-2023-Q4-011" has frequency 1 and gets high importance.